**Three Claude Desktop keys and the Claude Code policy they produce**

In Code sessions, Claude Desktop on 3P translates these keys into Claude Code managed settings, which outrank user and project settings but can be replaced by a separate Claude Code policy:

- `blockReadsOutsideWorkingDirectories` produces `permissions.blockReadsOutsideWorkingDirectories`.
- `userPluginMarketplacesEnabled`, when `false`, produces a `strictKnownMarketplaces` allowlist.
- `builtinToolPolicy` argument-scoped rules, such as `Bash(curl *)`, produce a `permissions.ask` rule for each rule set to `"ask"`.